# `it can't be used together with agent teams yet`

`it can't be used together with agent teams yet` is a reason Claude Code gives for starting without Code Mode, the experimental feature in which Claude writes JavaScript that makes tool calls. To keep agent teams on, update Claude Code to v2.1.326 or later. To stay on your current version, unset the agent teams variable and start a new session:

```bash
unset CLAUDE_CODE_EXPERIMENTAL_AGENT_TEAMS
```